At a plant that runs around the clock, the night shift starts late in the evening and ends the next morning. A production controller comparing daily totals needs to know which day that shift's output counts toward.

The `daily-production-report` skill in the Claude for Manufacturing plugin, published by Anthropic, does not impose one answer on every plant. When three shifts cross midnight, the production-day attribution rule, which decides the day a shift belongs to, is configured per site. The skill also requires the morning report to state which convention is in use.

The controller can read the convention on the report itself. The report's freshness banner adds a related check: it states the shifts the day actually holds, and a day with fewer shifts than usual says so and is not treated as a complete plant day.